**Q: I thought "the contract was in writing" was something a plaintiff has to prove. Is it one of the breach of contract elements in the claim-chart skill?**

It isn't. The claim-chart skill in Anthropic's claude-for-legal repository gives five baseline elements for breach of contract, drawn from the Restatement (Second) of Contracts and CACI 303: existence of a contract, plaintiff's performance or excuse for nonperformance, defendant's breach, causation (the breach caused harm), and damages. The template notes that the statute of frauds may add a writing requirement for certain contract types, but it treats that as a defense rather than an element of the prima facie case. It also warns that some jurisdictions split formation into offer, acceptance, consideration and mutual assent, and require these to be pleaded separately. The jurisdiction's own instruction or statute controls.